To decide how much oversight Claude gets while it works in the browser, click the drop-down menu on the chat input, either in the extension side panel or in Claude Desktop. One choice has Claude ask before each action, another has it review its actions for safety and keep going, and the last removes both approval pauses and automatic checks, apart from connector tools set to "Always ask." Claude in Chrome names these permission modes Manually approve (Manual), Automatically approve (Auto), and Skip all approvals (Skip), in that order.